**Q: I assumed a Claude Code skill is a script that only fires when I type its slash command. Is that right?**

Both parts need correcting. A skill is a markdown file containing knowledge, workflows, or instructions. Typing a command like `/deploy` is one way to use it, but Claude can also load a skill automatically when it is relevant. There is a choice about where it runs as well: a skill can run in your current conversation, or in an isolated context through a subagent, which runs its own loop separately and returns a summary. Skills are the most flexible of Claude Code's extensions.